**Reading the amount of a prepaid credit purchase**

A value of 1000 on a prepaid credit purchase in US dollars means 1,000 cents, or $10, because the Claude API compliance feed (`GET /v1/compliance/activities`) states the granted credit in the currency's smallest unit. Check `currency`, which holds the ISO 4217 code, before interpreting the figure in `amount_minor_units`. These two fields sit on the activity that logs an organization's prepaid credit purchases, `platform_prepaid_credits_purchased`.

```json
{
  "amount_minor_units": 1000,
  "currency": "USD"
}
```